**My queue worker discards any job that gets a 400 from the Claude API, since a bad request can never succeed. Sound logic?**

That rule can throw away valid jobs. A 400 `invalid_request_error` does cover problems with a request's format or content, but the Claude API also answers 400 when usage reaches a spend limit that you set on your organization or on a workspace. In that case the payload may be perfectly well formed.

Have the worker read the `message` in the response's `error` object before it discards anything. A message that names a problem with the request points to a validation error you need to fix. One exception affects the status itself: limits on the Claude Code workspace can come back as a 429 instead of a 400.